Reduce latency is Anthropic's guide to getting faster responses from Claude models such as Claude Haiku 5.5. It covers choosing a model and an effort level, shaping prompts, and streaming output. The effort level is set with the `effort` parameter, which steers how deeply Claude Haiku 5.5 thinks. Actual latency depends on prompt length, output length, and thinking effort.